**How do I remove one resource from a Managed Agents session without touching the rest of the session?**

Call the Delete Session Resource endpoint of the Claude API. It's an HTTP DELETE aimed at a single resource inside a single session:

```
DELETE /v1/sessions/{session_id}/resources/{resource_id}
```

The path names the session first and then the resource within it, so each request deletes exactly one resource. The endpoint belongs to the beta API, and Anthropic's examples send it with the header `anthropic-beta: managed-agents-2026-04-01`. On success it responds with a small confirmation object whose `type` is `"session_resource_deleted"` and whose `session_resource_id` tells you which resource was removed.